Kenji runs an outdoor-events app and keeps a hand-written table that maps words to tools for his Claude integration. Every new phrasing from a user means another row in the table.

Semantic search removes the table, and the Claude Cookbook recipe "Tool search with embeddings" (November 24, 2025) demonstrates it in Python. Tools and queries are converted into vectors with SentenceTransformer's all-MiniLM-L6-v2 model and compared by meaning, so an exact tool name is unnecessary. The recipe tests its `search_tools` function on an eight-tool library:

```python
test_results = search_tools("I need to check the weather", top_k=3)
```

That query returned:

```
1. get_weather (similarity: 0.560)
2. get_forecast (similarity: 0.508)
3. get_air_quality (similarity: 0.401)
```

The third match, `get_air_quality`, shares no word with the query in its name. Kenji can embed his own tool definitions the same way and pass plain sentences as the query.